**Review process for the Anthropic Terraform provider**

The review process for the Anthropic Terraform provider, the provider that manages an Anthropic organization and Claude Managed Agents resources as code, has a single stated rule. All pull requests to the GitHub repository anthropics/terraform-provider-anthropic require review from at least one maintainer before merging. The rule appears in the repository's CONTRIBUTING.md file and covers every pull request.